**I planned to mount the SWA Agent's `api.sock` file straight into my spiffe-helper sidecar. Any downside?**

Yes, and it concerns agent restarts. For Idira Secure Workload Access (SWA) on Kubernetes, mount the containing directory, `/tmp/swa-agent/public`, with a `hostPath` volume, and place it at that identical path inside the sidecar. A directory mount continues to work when the SWA Agent restarts, which is why it is used in place of the socket file.

With the paths matching, spiffe-helper reaches the agent through `agent_address = "/tmp/swa-agent/public/api.sock"` in `helper.conf`. It uses that socket to fetch the JWT-SVID, the short-lived token that your workload exchanges for Claude API access through Workload Identity Federation.